Not every file in Anthropic's claude-desktop-buddy repository falls under its MIT license. One exception is a set of frog GIFs that came from a community emoji collection at bufo.zone, and the README in their folder refers readers to the top-level `LICENSE` file about it. Those GIFs make up the example character pack called bufo, stored in `characters/bufo`.